**What should I back up so that agents and sessions survive on a self-hosted Claude Managed Agents server?**

First confirm that you've set up a database at all. Running without one is the default, and in that case the server holds agents, sessions, and session history in memory. A restart erases all of it.

With a database set up, the server stores that data there, which makes the database your main backup target. A few things live elsewhere if you enable them. File contents from the Files API go to your file store, and the secrets of new vault credentials go to a secret manager when one is configured. The log, traces, and metrics aren't stored by the server.